A user of Claude Desktop on 3P (third-party mode) may find that designs and slide decks on the device will not open while live artifacts (interactive pages) still work. That pattern matches `artifactsEnabled` being off or unset. Such a setting blocks opening designs and decks but leaves them undeleted. Live artifacts on a device are outside its reach, because they answer to a different managed-configuration key, `liveArtifactsEnabled`.